For a new agent in Claude Managed Agents, the advised starting point offers the prebuilt file and bash tools and leaves the two web tools off until a job calls for one. That means `web_fetch` and `web_search` each get `"enabled": false`, while the toolset's permission policy is set to `auto`, written as `"permission_policy": { "type": "auto" }` inside `default_config`. The toolset that carries these settings is `agent_toolset_20260401`.